The scheduler at a restaurant group wants to count Sunday bookings. After the reservation data moved from PostgreSQL to BigQuery, her Sunday figures stopped making sense, although she had kept the same number for Sunday in her filter. The sql-queries skill in Anthropic's Data Analyst plugin notes the reason: the two dialects number the days differently. PostgreSQL's day-of-week extraction returns 0 for Sunday, while BigQuery's returns 1 for Sunday, so her filter value has to change from 0 to 1. The syntax differs as well. Snowflake uses a dedicated `DAYOFWEEK` function, and Redshift uses `DATE_PART` with the `'dow'` part.

```sql
-- PostgreSQL
EXTRACT(DOW FROM created_at)  -- 0=Sunday

-- BigQuery
EXTRACT(DAYOFWEEK FROM created_at)  -- 1=Sunday

-- Snowflake
DAYOFWEEK(created_at)

-- Redshift
DATE_PART('dow', created_at)
```